Sofia, a freelance developer, has two wordings of a Claude prompt for a client's FAQ tool. The client wants to know which one goes live and why.

Comparing scores from a prompt evaluation workflow answers both questions. In that workflow, sample inputs are merged into a prompt and sent to Claude, a grader scores the responses (typically 1-10), and the scores are averaged into one measurement per prompt version. Sofia runs each wording through the process and compares the two averages to determine which performs better. In the Claude Academy example of this comparison, prompt v1 scored 7.66 and prompt v2 scored 8.7, so v2 was the better performer. From there Sofia has two options: use the better-performing version, or continue iterating on the prompt to reach even higher scores.